A developer who wants to add closed captions or live transcription to a Windows application built on the Zoom Meeting SDK can find a worked C++ example in Anthropic's knowledge-work-plugins repository on GitHub. The example is part of the partner-built Zoom plugin for Claude, which helps plan, build and debug Zoom integrations. Inside that plugin, the guide sits among the Windows Meeting SDK examples at `skills/meeting-sdk/windows/examples/captions-transcription.md`.